**The status looks fine, but the collector has nothing**

Lena, a data engineer, runs Claude Code in the terminal through a cloud provider that she set up herself, on a computer whose managed settings name her organization. Her administrator can't find her activity in the OpenTelemetry collector, although `/status` shows `configured to send to` in the **Telemetry** row.

Her session doesn't use the connection from the Enterprise Admin Console, so it has no token to reuse for the collector. Sessions like hers can still send data, and a collector that requires a token refuses it. The **Telemetry** row reads the same either way, so the administrator has to check at the collector itself that the data arrives.

To give such sessions a credential, the administrator sets an **OTLP headers helper script** in the console and installs it on each computer. It runs only where the computer accepts the organization's commands.